`skill_id` in a `"type": "custom"` entry tells the Claude Messages API which uploaded Agent Skill (a folder of instructions, scripts and resources) to load. Its value is the ID returned when the Skill is created, so the work has two steps in the Python SDK: upload the folder, then reference the returned ID, which looks like `skill_01AbCdEfGhIjKlMnOpQrStUv`. The request that carries this `container` also needs the code execution tool.

```python
import anthropic
from anthropic.lib import files_from_dir

client = anthropic.Anthropic()

dcf_skill = client.skills.create(files=files_from_dir("/path/to/dcf_skill"))

container = {
    "skills": [{"type": "custom", "skill_id": dcf_skill.id, "version": "latest"}]
}
```